To remove the copy of an upload that a claude.ai chat keeps for running code, delete every chat that uses the file. The copy in question belongs to chats where the file was uploaded with code execution turned on. A Claude Enterprise organization cannot clear it by passing the file's ID to the Compliance API's Delete file endpoint, because that call leaves the code execution copy behind.